Before a walk-through with visitors, a plant manager reads a message saying the operations display has been refreshed. She wants to know how far to trust it, and whether it means tomorrow's refresh is arranged too.

Claude for Manufacturing, a plugin in Anthropic's claude-plugins-official repository, has a rule for this. A skill, one of the plugin's markdown files that shape how Claude works, may say the dashboard was updated only when the publish call returned a URL in that same run, per the plugin's `live-dashboard.md`. After a successful publish, "Updated the Operations Command Center" is allowed, because it is a statement about a call that ran.

Such a message is never a statement about a schedule. A skill may not say "the dashboard will update every morning", because nothing in the plugin makes that happen. The message the manager read covers one run only.